**A 2-hour wait after Anthropic enables connector sign-up**

Someone adds your Claude connector and sees no sign-up offer. Before looking at the person's account or the connector's setup, find out whether Anthropic has enabled the feature for your listing, and when. An activation under 2 hours old might not have reached users yet, so retry later. The missing element is the **Continue with Claude** dialog box of sign-up from your connector, part of the Sign in with Claude beta.